The expected Zoom webhook signature, as computed in the authentication guide of the partner-built Zoom plugin (anthropics/knowledge-work-plugins), is produced in three steps. First, a message is assembled from the literal `v0`, the `x-zm-request-timestamp` header and the JSON-stringified request body, separated by colons. Second, an HMAC-SHA256 (a hash keyed with a secret) of that message is taken with the webhook secret and output as hex. Third, `v0=` is placed in front of the digest.

```javascript
const message = `v0:${req.headers['x-zm-request-timestamp']}:${JSON.stringify(req.body)}`;
const signature = crypto
  .createHmac('sha256', secret)
  .update(message)
  .digest('hex');

const expected = `v0=${signature}`;
```